**Two services, one that exports project attachments and session data, one that removes content. What scopes does each Compliance API key need?**

Both need a Compliance Access Key, created in claude.ai by the primary owner or an organization owner.

For the exporter, `read:compliance_user_data` is the scope. It covers chats, files, projects, project attachments, sessions, users, and group members, so attachments and sessions both fall under it.

For the service that removes content, add `delete:compliance_user_data` alongside the read scope. That second scope is the one for deletes, and the exporter has no use for it.

A Console Admin API key can't substitute in either case, because calling these endpoints with one returns a 403. A standalone Claude Console organization (no parent) can't create a Compliance Access Key at all.